**Standard code execution pricing on the Claude API**

Standard pricing for the code execution tool applies to requests that include neither `web_search_20260209` nor `web_fetch_20260209` (nor a later version of those web tools). Under it, the charge is based on execution time, which is tracked apart from input and output token usage. Execution time carries a minimum of 5 minutes, so a shorter run is still counted as 5 minutes.